**We're onboarding an eligible customer to Enterprise Frontier Safeguards on Amazon Bedrock. Could they own the S3 bucket while our team handles the Safety Case reviews?**

Those two responsibilities go together. As an Enterprise Frontier Safeguards (EFS) platform, you decide for each eligible end customer who holds the S3 bucket and KMS key, and that holder is also the party who reviews Safety Cases.

If you hold the bucket and key, the end customer's data is stored in your bucket and your company does the reviewing. If the end customer holds them, the data is stored in their bucket and they review. To keep reviews with your team, hold the bucket and key yourself. The choice is made per customer, so it can differ across your end customers.